A frontend developer, Aisha, sees a red 500 error in her browser and is about to paste only that into her request for help. Her server terminal and database logs are printing messages too, and she is unsure whether they belong.

In Anthropic's guide "Scaling agentic coding across your organization", the content-rich debugging prompt example gives Claude Code errors from every layer. It includes the full server stack trace, which begins at `UserController.login` on line 45 of `userController.js`. It adds the database connection errors from the logs: `password authentication failed for user "myapp_user"` and `relation "users" does not exist`. It also includes the browser console error:

```
POST http://localhost:3000/api/auth/login 500 (Internal Server Error)
```

In that sample, the browser shows a failed request with status 500, while the database logs name specific failures. Following the example, Aisha includes all three.